**`agent.name` on the Claude Code cost counter**

`agent.name` is an attribute of `claude_code.cost.usage`, Claude Code's OpenTelemetry cost metric, and it holds the subagent type that issued the request. Built-in agent names and agents from official-marketplace plugins appear verbatim. Other user-defined agent names are replaced with `"custom"` unless `OTEL_LOG_TOOL_DETAILS=1` is set. The attribute is absent when the request was not issued by a named subagent type.